**The `google_managed_project_data_controls` response object**

`"google_managed_project_data_controls"` is the `type` of the object that the Claude API's beta Update Google-Managed Project Data Controls endpoint returns with HTTP 200. The object describes a Google Cloud project's encryption key and storage bucket settings for Claude on Google Cloud's Agent Platform. Anthropic's sample response has five top-level fields: `cmek`, `project_number`, `storage`, `type` and `updated_at`. An organization has one such object for each Google Cloud project it has proved it owns, and it can read and update the object but cannot create or delete it.